Moving agent code between SDK languages changes how skill entries are spelled in Claude Managed Agents (beta). Each entry states the kind of skill, its identifier, and optionally a version. In PHP the identifier is `skillID`, in Java it is `skillId`, and in Go and C# it is `SkillID`, next to `Type` and `Version`. All of these correspond to the three fields of a `skills` array entry: `type`, `skill_id`, and `version`.